**`encrypted_content` in `advisor_redacted_result`**

The `encrypted_content` string on an `advisor_redacted_result` block is an opaque blob that contains the advisor tool's output in the beta Claude Messages API (`POST /v1/messages`). The rule for clients is to round-trip it verbatim, meaning the value goes back to the API exactly as it was received. Do not inspect the blob, and do not modify it.

```json
{"type": "advisor_redacted_result", "encrypted_content": "...", "stop_reason": null}
```